**What a malformed origin does to an MCP App's declaration**

One badly formatted origin doesn't invalidate the whole list of websites that an MCP App declares for embedding in Claude. Claude handles it as if it had never been declared, and the other entries stay in effect. Formatting to check includes a leftover path, a slash at the end, and an internationalized host name that hasn't been converted to its `xn--` form. An origin such as `https://editor.example.com`, with nothing after the host, is well formed. These rules govern the entries of `_meta.ui.csp.frameDomains` on the view's `ui://` resource.